**Which API replaces legacy completions calls after the 2026-10-21 upgrade**

Developers who upgrade Anthropic's Go, Java, Ruby, or TypeScript SDK, or the `ant` CLI, to a release that uses Claude API version `2026-10-21` should send their requests to the Messages API. The older interface is missing from those releases, and it could not serve newer models or features in any case, because they don't support it. That dropped legacy interface is the Text Completions API.